The shared responsibility model for Claude Enterprise MCP tunnels assigns three tasks to Anthropic. It restricts tunnel access so that only Anthropic can send requests. It validates the organization's server certificate against the organization's certificate authority (CA) before it sends requests to the organization's proxy. It also sends Claude's requests only to tunnels that the organization owns.